Three layers of middleware sit between a courier-dispatch agent and Claude Fable 5.1, and nobody on the team can say whether one of them rewrites past messages. Such edits fail the Claude API's prefix check on thinking blocks.

There are two ways to find out. The first is to run a session with `prefix_mismatch_behavior: "drop_block"`, set under `thinking.block_binding`, and log `input_transformations`. That setting needs the beta header `thinking-binding-controls-2026-08-01`.

The second is to capture the exact requests over a few normal turns and confirm that consecutive ones are the same up to the appended turns. In plain Python, with the request bodies saved as dictionaries:

```python
for prev, curr in zip(requests, requests[1:]):
    assert prev.get("system") == curr.get("system")
    assert prev.get("tools") == curr.get("tools")
    n = len(prev["messages"])
    assert prev["messages"] == curr["messages"][:n]
```

A failing assertion marks the turn where something was edited.